Editing an agent while it keeps taking requests makes Kwame uneasy. He administers a booking-change agent for a car rental company on Claude Managed Agents, and risk detection has just flagged it. His first idea is to switch off the web form that sends it work.

Claude Managed Agents can stop the agent directly. Kwame goes to the page that shows the agent's risk detection findings, clicks **Pause agent**, and confirms. Running sessions stop and no new ones can begin, so he can apply the fix and update the existing sessions before he resumes.

He should weigh the cost before confirming. The pause ends the sandboxes of all the agent's sessions, and those sandboxes don't return when the agent is resumed.